# Audit walkthrough: checking model IDs across existing agent definitions

Lena inherited four agent definitions for Claude Managed Agents (beta) and wants to confirm that each names a supported model. The model is one part of the agent, next to the system prompt, tools, MCP servers and skills. The environment only configures where sessions run, so she reads the agent code and leaves the environments alone. The first definition uses the Python SDK:

```python
from anthropic import Anthropic

client = Anthropic()

agent = client.beta.agents.create(
    name="Coding Assistant",
    model="claude-opus-5-6",
    system="You are a helpful coding assistant. Write clean, well-documented code.",
    tools=[
        {
            "type": "agent_toolset_20260401",
            "configs": [
                {"name": "web_search", "enabled": False},
                {"name": "web_fetch", "enabled": False},
            ],
        },
    ],
)
```

**Agent 1, `claude-opus-5-6`: supported.** In the 5-series, the Opus options are `claude-opus-5-6`, `claude-opus-5-5` and `claude-opus-5`. Sonnet mirrors them with `claude-sonnet-5-6`, `claude-sonnet-5-5` and `claude-sonnet-5`. Haiku has one entry, `claude-haiku-5-5`.

**Agent 2, `claude-sonnet-4-6`: supported.** It is the only 4-series Sonnet on the list. The 4-series Opus entries are `claude-opus-4-8`, `claude-opus-4-7`, `claude-opus-4-6` and `claude-opus-4-5-20251101`.

**Agent 3, `claude-haiku-4-5-20251001`: supported.** This dated ID completes the six 4-series models.

**Agent 4, `claude-mythos-5-1`: supported.** Fable and Mythos appear in matching pairs: `claude-fable-5-2` with `claude-mythos-5-2`, `claude-fable-5-1` with `claude-mythos-5-1`, and `claude-fable-5` with `claude-mythos-5`. The list also includes `claude-mythos-preview`, which has no Fable counterpart there.

All four IDs match supported entries exactly, so Lena changes nothing.